The treasurer of a charity clicked "reject" on a donor mailing, yet Claude's mail tool fired anyway. The app uses the Claude API's TypeScript tool runner (beta), the SDK helper that executes tool calls in a loop, and its rejection code passed only the assistant turn to `pushMessages`.

In both the TypeScript and PHP runners, pushing the assistant turn alone leaves the tools running. A denial takes two messages: the assistant message carrying the yielded message's content, and a user message holding a `tool_result` for every call.

```typescript
runner.pushMessages(
  { role: "assistant", content: message.content },
  { role: "user", content: toolResults }
);
```

PHP has the same shape:

```php
$runner->pushMessages(
    ['role' => 'assistant', 'content' => $message->content],
    ['role' => 'user', 'content' => $toolResults]
);
```

If the message asks for three tools, `toolResults` needs three entries. Limit the number of turns as well.